**Create a Message Batch endpoint on Google Cloud (Anthropic managed)**

Create a Message Batch on Google Cloud (Anthropic managed) is a POST request that submits multiple Claude Messages API requests as one batch. The host is `claude.googleapis.com`, and the path contains the project, the `global` location and the workspace ID:

```
https://claude.googleapis.com/v1/projects/$ANTHROPIC_GOOGLE_CLOUD_PROJECT/locations/global/workspaces/$ANTHROPIC_GOOGLE_CLOUD_WORKSPACE_ID/invoke/v1/messages/batches
```

`$ANTHROPIC_GOOGLE_CLOUD_PROJECT` holds the project and `$ANTHROPIC_GOOGLE_CLOUD_WORKSPACE_ID` holds the workspace ID. After the `invoke` segment comes `/v1/messages/batches`, the same path that the Claude API uses.